# Design Note: One Project per Investment Thesis

**Context.** A team using Claude for Financial Services researches several investment theses at once, and each thesis runs from market research to a committee memo over many conversations.

**Decision.** The team gives every deal or thesis its own project. In Claude, a project is a space for organizing related documents, and it builds a knowledge base that Claude can reference across multiple conversations. Context therefore carries through the whole analysis.

**Contents and organization.** Each project holds relevant source materials, such as 10-Ks (annual SEC filings), investor presentations and financial models. Different analysis phases stay in dedicated project spaces, and clear naming conventions make items easy to find.

**Research phase.** Claude compiles sector trends, competitive analysis and company comparisons using data from integrated sources. One such source is the Daloopa Connector, an integration that provides financial data from 3,500+ public companies. Its coverage includes SEC filings, financial statements and operational KPIs (key performance indicators). Claude then helps synthesize earnings calls, SEC filings and research reports into a view of the market.

**Memo phase.** The final deliverable is investment committee documentation. Claude generates it with financial analysis, market research and investment rationale included. It can follow the firm's standard templates and keep the different sections of a long memo consistent with one another.

**Rationale.** The memo depends on the earlier research, and a project lets Claude refer to the same uploaded materials in both phases. Separate projects keep each thesis's documents organized together.